**Getting one word back for the code to act on**

Tomás maintains the chat wall for a running club's app. His code needs a plain yes or no for each message, and he has been sketching string searches to dig a verdict out of a longer reply.

The closing instruction in the Claude Cookbook recipe "Building a moderation filter with Claude" (published March 3, 2024) is written for this need. After the guidelines for the two categories, the prompt ends like this:

```
Here is the user-generated text to categorize:
<user_text>{{USER_TEXT}}</user_text>
Based on the guidelines above, classify this text as either ALLOW or BLOCK. Return nothing else.
```

Tomás replaces the placeholder `{{USER_TEXT}}` with the real message and sends the prompt through the Claude API. The response should be either "ALLOW" or "BLOCK", which tells his app how to handle the message under the club's guidelines. In the recipe's sample runs, `claude-haiku-5-5` returned exactly one of those two words for each comment.